# Incident review (hypothetical): a recipe assistant stops remembering new dishes

**Setup.** A meal-planning app built on Claude Managed Agents kept every user's favorites, its shared cooking reference and its project notes in a single memory store. Memory stores are a beta feature that persists agent knowledge between sessions. Every session attached the store with `read_write` access.

**What users saw.** Old favorites still loaded and could be changed, but new dishes were never saved.

**Cause.** The store had reached 10,000 memories. At that point new memories fail by both routes: the backend's TypeScript `client.beta.memoryStores.memories.create()` calls (`POST /v1/memory_stores/{memory_store_id}/memories`) and the agent's file writes to unmapped paths, which would have become new memories. Existing memories remain readable and editable, so the app looked mostly healthy.

**Immediate fix.** The team attached a fresh store for new content and reattached the full one as `read_only`. The agent could consult both stores and wrote only to the fresh one.

**Why growth was hard to trace.** Sessions that merely looked up reference material held write access they never needed, so any session could have been the source of the growth.

**Follow-up actions.**

1. Split the data into one store for each user, one for shared cooking knowledge and one for project context. The 10,000 limit applies to each store separately, so narrower stores are less likely to fill.
2. Attach the shared reference as `read_only` in sessions that only read it, and reserve `read_write` for sessions that add memories.
3. Shrink stores before they fill. Either delete stale or redundant entries with `client.beta.memoryStores.memories.delete()` (`DELETE /v1/memory_stores/{memory_store_id}/memories/{memory_id}`), or run a dreaming session, which consolidates fragmented content into a new output store.